**The company we're looking at has net retention above 100%, so churn can't be a problem. Would Anthropic's unit-economics skill agree?**

Not on that figure alone. The unit-economics skill in the private-equity plugin of anthropics/financial-services warns that "NDR above 100% can mask high gross churn if expansion is strong enough". It defines net retention (NDR) as the percentage of beginning ARR (annual recurring revenue) retained including expansion, while gross retention is the percentage of beginning ARR retained excluding expansion. Because expansion counts toward only the net figure, strong expansion can hide heavy losses in the existing base. The skill therefore tells Claude to always show both gross and net retention.